While a tool call is still executing, an agent may have other work that it could do or a message that deserves a reply. The Claude Managed Agents beta has an option that allows both to happen without waiting for the call to finish. Enabling it affects client code, because the way that the client answers tool calls becomes different, so a developer should learn the changed handling first. The option is called async tools, and it is turned on when the session is created.